Dynamic workflows, a feature of Claude Managed Agents (beta) controlled by the `workflows` setting, need a companion in the agent's `system` prompt: a line saying when to start a workflow run. The setting supplies only the ability, and the prompt line supplies the circumstances for using it. Two mistakes are to be avoided. One is enabling workflows with no such line. The other is writing the line without a condition, so that it calls for a run on every task.